**I built a prototype around MCP authorization and would love to demo it to the group. How do I get time on their call?**

Reply to the agenda thread. Ahead of every Auth IG Call, a facilitator of the Model Context Protocol (MCP) Authorization Interest Group opens an agenda thread in the `#auth-ig` channel on the MCP Contributors Discord, and anyone may ask for a slot there. Your reply should state three things:

1. The topic.
2. The ask, meaning whether you want feedback, a decision, or awareness.
3. The time you need.

For example, you could write: "Demo of my per-tool scope prototype, asking for feedback, 10 minutes." The facilitators then settle the agenda and hand out time slots before the call, which runs 45 minutes in total.